**Git SSL settings for runner hooks under Anthropic-managed git**

On a Claude Code self-hosted runner using Anthropic-managed git, set `GIT_SSL_CAINFO` for that git's address. The reason is a breaking change dating from version 2.1.283 and reported in the 2.1.359 notes on January 5, 2027. It affected the `post-session` and `checkout` hooks, which stopped receiving `GIT_SSL_NO_VERIFY`.